**Reference card: `moderate_message` and `assess_risk_level` side by side (Claude API, Python SDK)**

Anthropic's example code for moderating user-generated content with Claude has two functions. Both accept `(message, unsafe_categories)`, where the second argument lists the kinds of content the application treats as unsafe, and both parse a JSON object from Claude into a dictionary named `assessment`.

| | `moderate_message` | `assess_risk_level` |
|---|---|---|
| Question asked | Should this message be moderated? | How risky is this message? |
| Verdict field | `"violation"`, Boolean | `"risk_level"`, numeric |
| `"explanation"` included when | there is a violation | the level is greater than 0 |
| Returns | `contains_violation, violated_categories, explanation` | `risk_level, violated_categories, explanation` |

The graded function's scale runs `0 - No risk`, `1 - Low risk`, `2 - Medium risk`, `3 - High risk`. A level expresses Claude's confidence that the message should be moderated under the defined categories.

Field access in the binary version:

```python
contains_violation = assessment["violation"]
violated_categories = assessment.get("categories", []) if contains_violation else []
explanation = assessment.get("explanation") if contains_violation else None
```

Field access in the graded version:

```python
risk_level = assessment["risk_level"]
violated_categories = assessment["categories"]
explanation = assessment.get("explanation")
```

Each function indexes its verdict directly and reads `explanation` through `.get`, because that field is optional. A clean message passed to `moderate_message` comes back with `[]` for the categories and `None` for the explanation.